# How to start a `modernize-transform` run

The `modernize-transform` command belongs to the Code Modernization plugin for Claude Code, in Anthropic's claude-plugins-official repository. It rewrites one legacy module in another stack, with tests proving equivalent behavior, and writes to `modernized/$system/$module/`. Its header declares these arguments:

```
argument-hint: <system> [module] [target-stack]
arguments: system module target_stack
```

**1. Put the legacy code in place.** The command looks for it at `legacy/$system`, which is often a symlink to the real location. Claude is told to run `readlink legacy/$system` and report the destination in one line before starting. If the path is missing, nothing can run, so Claude is told to stop and give this fix:

```
/code-modernization:modernize $system --source <path to the code>
```

**2. Decide whether to name the module and stack.** Both arguments are optional. When either is empty, Claude is directed to `analysis/$system/MODERNIZATION_BRIEF.md`. From there it takes the target stack the brief names, and the first module of the earliest phase whose `Command:` is `transform` that does not yet have `modernized/$system/<module>/TRANSFORMATION_NOTES.md`. Without a brief, the target comes from `INTENT.md`. Claude is told to say which it picked.

**3. Install the target toolchain.** The target stack's runtime, package manager and test framework must respond. The command lists these checks: `java -version` and `mvn -v`, `node -v` and `npm -v`, or `python3 -V` and `pytest --version`. If they fail, Claude is told to stop, say what to install, and point to:

```
/code-modernization:modernize-preflight $system $target_stack
```

The reason given is that reaching the plan gate, where the user approves the plan, with a broken toolchain would only defer the failure.